A manufacturer's maintenance-manual assistant runs on infrastructure built by in-house scripts, with no CloudFormation or Terraform involved. One script wiped the IAM roles that Anthropic used to reach an Amazon S3 bucket, and an engineer is about to rewrite them from memory under tidier names.

Memory and new names won't do. For customer-owned storage in Enterprise Frontier Safeguards (EFS, a Claude Platform beta), the roles have to be restored exactly as they were. With your own tooling, that means creating the roles again under the same names, and giving them the trust policies and permissions found in the file from the **Connect storage** dialog. The engineer should locate that file and copy both parts from it. If nobody kept the file, the next step is to contact the Anthropic account team.